A bioinformatician's R script broke, and she suspects that the Claude Science desktop app, installed months ago, tampered with her packages. She wants to know what it put on her machines.

The app keeps its data in a single folder in the home directory: `~/.claude-science` on macOS and Linux, and `%USERPROFILE%\.claude-science` on Windows. On Linux, the `claude-science` command installs to `~/.local/bin`. On Windows, the app installs to `%LOCALAPPDATA%\Programs\ClaudeScience` and adds that folder to the user PATH. Beyond that, it doesn't modify an existing conda installation, R libraries, or shell configuration, so she can look elsewhere for the cause.

The app has closed, with standalone access ending December 16, 2026 (January 8, 2027 for Enterprise). Saved work isn't deleted when access ends, and she can add it to Claude at claude.ai/move-claude-science.